Adspirer Marketing Analytics & Attribution, a read-only marketing analytics plugin in the Claude marketplace, lists eight tools in addition to its per-platform ones such as `google_ads_analytics`. Those eight are:

```
audit_conversion_tracking
diagnose_funnel
competitor_ads_research
get_campaign_performance
get_meta_campaign_performance
get_connections_status
get_usage_status
get_tool_schema
```

Five of the names start with `get_`, and the other three do not.